The proven-homepage requirement in Sign in with Claude (beta) applies whenever you send a change to an OAuth app for review from the Claude Console. The app's homepage has to be on a proven domain, one whose control was shown with a DNS TXT record. A single exception exists: a change that does nothing except remove the homepage or the logo can be sent without it.